**Q: I heard Python's toml 0.10.2 mangles control characters when dumping strings. It just writes bad output, nothing worse?**

It can also crash. The run1-toml difference report in Anthropic's code-migration-kit-with-claude-code verified two behaviors of `_dump_str` in toml 0.10.2 by executing the Python original.

With an embedded control character, the function produces malformed TOML because the escape backslash is dropped. With a control character at the start of the string, it raises IndexError:

```python
_dump_str('a\x01b')  # "ax01b"
_dump_str('\x01')    # IndexError
```

The crash was verified for `'\x01'`, `'\x1b[31m'`, `'\x00'` and `'\x7f'`. The report therefore called the scratch-baseline translation's claim about `_dump_str` true and understated.